# Troubleshooting: my Dispatch memory and chats haven't moved

**Applies to:** people who used Dispatch, the Claude Cowork feature for messaging Claude from a phone so that it worked on their computer.

**Symptom:** You expected your Dispatch chats, your Dispatch memory, or both to carry over on their own, and they haven't.

**Cause:** Dispatch has been retired, and the retirement doesn't relocate your data for you. The same rule covers both kinds of content:

- **Memory.** Your Dispatch memory moves only when you decide to move it.
- **Chats.** Your Dispatch chats move only when you decide to move them.

If you haven't made that choice, finding that nothing has moved is the expected behavior and not a malfunction. Waiting longer won't change the result, since the move depends on your decision.

**Resolution:**

1. Open the Claude support article "What happened to Dispatch in Claude Cowork" at https://support.claude.com/en/articles/13947068.
2. Read its explanation of how to keep your Dispatch memory and chats, and follow it for the content that you want to retain.
3. Check the same article for guidance on where to work next now that Dispatch is retired.

**Related question:** *Can I go on using Dispatch instead of moving anything?* Dispatch is a retired feature, so plan your future work elsewhere. The support article above covers where former Dispatch users can continue.